A database server in session-based MCP (Model Context Protocol) could expose a `connect_database` tool and add `query` and `list_tables` to its later `tools/list` results once that tool had been called. This was legal, because `tools/list` could change its results during a session's lifetime, and the same held for `resources/list` and `prompts/list`. SEP-2567, the proposal created on 2026-03-11 that removes sessions, calls this category mutable list endpoints.